Five questions help a developer review a prompt before it ships on an MCP (Model Context Protocol) server. Does it fit what this server is for? Has it had thorough testing ahead of deployment? Are the instructions clear and specific? Does it work well with the tools that are available? Which arguments will users have to supply? Each question matches one of the best practices for creating MCP prompts, the predefined user and assistant messages that clients use.